**Worked example: one CSV cleanup job on two sandboxes that you start yourself**

A developer wants an agent to clean `orders.csv` and write `orders_clean.csv`. Her company obtained self-hosted Claude Managed Agents by asking its Anthropic account team. She belongs to a Claude Console organization that has access, so she signs in to the Console and switches to that organization.

The agent reads and writes files in the working directory of its sandbox. She tries two kinds of sandbox.

*With a worker that she starts:*

1. She copies `orders.csv` into the working directory.
2. Only then does she send the message that describes the cleanup.
3. After the agent has finished, she reads `orders_clean.csv` from that same directory.

The order of steps 1 and 2 matters: files go in ahead of the message.

*With a container that she starts for each session:*

1. She stages `orders.csv` in a directory for the session.
2. She mounts that directory as the container's working directory.
3. She sends the task and waits for the container to exit.
4. She collects `orders_clean.csv`.

The two setups differ at both ends. A worker takes files placed in its working directory and gives them back from the same place. A per-session container takes a staged, mounted directory, and its results are gathered after exit.